Recreating Application Default Credentials for Claude Code on Claude Models on Google Cloud (Anthropic managed) takes one of two forms. Service account users point `GOOGLE_APPLICATION_CREDENTIALS` at a new key file in the shell or CI job that runs Claude Code. Google account users run `gcloud auth application-default login` and make sure `GOOGLE_APPLICATION_CREDENTIALS` is unset, because Claude Code otherwise uses the file it names and ignores what the command saves. Either path is the fix when Claude Code reports `Could not load Google Cloud credentials`.